AWS's Web Search Tool, used through Amazon Bedrock AgentCore Gateway, is the web search option for a Claude Managed Agents (beta) agent on Amazon Bedrock. It fills in for `web_search`, the built-in tool that Bedrock does not offer. The built-in `web_fetch` tool, which fetches content from a URL, is missing on Bedrock as well, and the AWS tool is named as an alternative for web search only.